A dashboard for a wedding-planning assistant graphs how many times old reasoning was rejected per hour, and the line jumps whenever one couple has a long session. The developer cannot pick a threshold that separates a real incident from a chatty user. The assistant calls Claude Opus 5.5 on the Claude API.

The total count misleads because of how preserved thinking works. Each `thinking` block is bound to the `system` prompt, `tools` and messages before it. One edit to an earlier turn invalidates every block after it, and the same stale block fails again on each later request that replays it. A single broken conversation can therefore produce many `prefix_binding_mismatch` entries. The production alert should fire on the first `prefix_binding_mismatch` entry per conversation and ignore repeats within it. That tells the developer which conversations broke and at which turn, the measure that shows whether a fix worked.